The troubleshooting table in the Zoom Cobrowse SDK get-started guide, part of the Zoom plugin in anthropics/knowledge-work-plugins, pairs four test problems with a check for each. When the SDK doesn't load, verify that the SDK Key in the CDN URL is correct. When the PIN isn't showing, check the browser console for errors. When the agent can't connect, verify that the PIN is correct and that the session is still active. When the connection fails, check that HTTPS is being used, or a loopback host for development.